A Go application that asks Claude for a very long answer without streaming can end up with a failure or a timeout and no response from Anthropic at all. The cause can lie between the application and the Claude API, since some networks drop idle connections after a period of time. Two habits follow for users of the Anthropic Go SDK: avoid pairing a large `MaxTokens` value with a non-streaming call, and consider the streaming Messages API, `client.Messages.NewStreaming()`, whenever a request will run long.